`MemoryTool20250818Param` is the memory tool's struct in the Anthropic Go SDK. It belongs to the Anthropic-defined tools for the Claude API, and its name has their usual shape: the version `20250818` followed by `Param`. Because `Name` and `Type` are `constant.*` types with valid zero values, an empty literal declares it. Wrap it in `ToolUnionParam` with the matching `Of*` field.

```go
memory := &anthropic.MemoryTool20250818Param{}
```